**What does "outside the scope of this re-review and not posted" mean?**

*Saw that phrase at the end of a sentence in Claude's review summary. Meaning?*

It is how Claude Code Review, the managed GitHub pull request reviewer, reports findings on code that hasn't changed since the last review. A later review that starts on its own, such as after a push, focuses on what changed. Findings in the untouched parts of the pull request aren't posted as comments. The review body counts them instead, in a sentence that ends "outside the scope of this re-review and not posted". To have them reported, post `@claude review` as a new top-level comment on the pull request, and Claude covers the whole pull request again.